Every time Amara restarts the container that runs the MCP Inspector for her QA team, the testers have to authorize their servers and type their secrets again. The cause is the secret store that the Inspector chose. With no reachable OS keychain and no store named in `MCP_INSPECTOR_SECRET_STORE`, it falls back, and in a container whose secrets directory is not on a mounted volume the fallback is `memory`. That store lasts for the session only. The Inspector picks it because a file in the container's writable layer would be lost anyway.

Amara's fix is to mount a volume on the secrets directory, which by default is `~/.mcp-inspector`, home of `secrets.json`. With the volume in place, the MCP Inspector uses the file store, which survives a restart. That file is unencrypted unless she supplies a key, preferably through `MCP_INSPECTOR_SECRET_KEY_FILE`.